**Should I lock down the schema for my eval cases before picking how to grade them?** I like to design data first, and I'm unsure what type to give `expected`.

Reverse that order. When building an eval for a Claude-powered app, choose the grading method first and let the shape of `expected` follow from it. Most cases do carry an `expected` field next to the input, but it doesn't always hold a ground-truth answer. A programmatic check needs a literal target there, while a pairwise comparison needs a baseline response and a pointwise judge might need rubric text. If you fix the field as "the correct answer" up front, you've assumed one grader before deciding whether it suits your outputs.